Claude Managed Agents, Anthropic's suite of APIs for building and deploying agents, can be used together with NVIDIA OpenShell, NVIDIA's open source secure runtime software. According to Anthropic, customers who combine the two can do three things: limit what an agent can do, review what the agent did, and confirm that the limits are in place.